**Claude Console API keys and telemetry destinations**

API keys from the Claude Console, Admin API keys included, were limited on December 9, 2026 to viewing and testing telemetry destinations. Adding, changing, disabling or deleting a destination takes one of three routes: the Console itself, a sign-in to the `ant` CLI as an admin, or a service account's `org:admin` token. When you use the sign-in or the token, leave `ANTHROPIC_API_KEY` unset:

```bash
unset ANTHROPIC_API_KEY
```